**`plugin.json` is optional in a Claude Code plugin**

The manifest file `plugin.json` is not required for a Claude Code plugin to load. If it is absent, Claude Code looks in the standard layout, meaning the default location for each kind of component, and loads the components it finds there. Since no manifest supplies a `name` in that case, Claude Code takes the plugin's name from its marketplace entry. For a plugin loaded with the `--plugin-dir` flag, the directory name becomes the plugin name.